Before sending an effort change inside `messages`, an application should check both its model and its platform, since platform availability varies. The eligible models are three from the Opus line (Claude Opus 5, 5.5 and 5.6), two each from Fable, Mythos and Sonnet (Claude Fable 5.1 and 5.2, Claude Mythos 5.1 and 5.2, Claude Sonnet 5.5 and 5.6), and Claude Haiku 5.5 with thinking on. On these, a `role: "system"` message with `content: []` and `output_config: {effort: ...}` adjusts effort for later turns. This Claude API beta is per-message effort, `mid-conversation-output-config-2026-07-01`.